**Q: Fixed thinking budget, model's choice, or no thinking at all. Which of these does Claude actually support?**

All three exist, the last with a limit. Thinking means Claude works through a problem in thinking blocks before writing its answer.

A fixed budget is extended thinking, the manual mode. You set the number of thinking tokens with `budget_tokens` on each request.

The model's choice is adaptive thinking. For every request, Claude decides whether to think and how much.

An answer with no up-front thinking comes from turning thinking off, and only some models allow that. Don't assume it is available everywhere; confirm that the model you picked permits it.